An admin screen for a language school's homework-feedback service lists unfinished batches, and staff want each tagged "active" or "resting." The batches are workflow runs in a Claude Managed Agents (beta) session with dynamic workflows.

No endpoint lists runs, so the screen already finds open ones by listing the session's events with `types[]` set to `workflow_run.created` and `workflow_run.status_ended`. Adding `workflow_run.status_running` and `workflow_run.status_idle` to `types[]` supplies the tag. For each open run, the newest status event says running or idle, once the run has such an event. A run with none yet stays untagged.

The "active" tag deserves modest wording. `workflow_run.status_running` does not mean a thread is at work, and a run paused after an interrupt might still show as running.